**An advisor from the same family can still be rejected**

Sharing the Fable name doesn't make a model an acceptable advisor. Claude Fable 5.1 advises a Claude Opus 5 executor without trouble, as does Claude Opus 5, and they are just two of several valid options for that executor. Put Claude Fable 5.2 in the executor role and either advisor causes a 400 error, because only Claude Fable 5.2 and Claude Mythos 5.2 qualify. These pairing rules belong to the advisor tool, which is in beta.